`sandbox.credentials` is a Claude Code setting that was added in version 2.1.187. It applies to sandboxed commands, the commands that Claude Code runs inside its sandbox, and blocks them from reading two kinds of material. One is credential files, and the other is secret environment variables.